Farm managers using a crop-planning service can ask a quick question about planting dates or request a full season plan. Quick answers are Messages API requests, and season plans are Managed Agents sessions. The service runs on Claude Models on Google Cloud (Anthropic managed). Its developer wants to know which of the two features consumes more tokens.

OpenTelemetry tracing suits this, since tracking token spend and latency is among its uses. On Claude Models on Google Cloud (Anthropic managed), it is available for the Messages API and for Managed Agents alike, on all models. Each request becomes a trace made of spans, the individual steps such as a model request or a tool use, and it can be linked to the feature that sent it. Span delivery is best effort, so spans aren't a complete record of API usage.